**I just opened anthropics/claude-code-monitoring-guide and there are several files. Is `claude_code_roi_full.md` the one to read first?**

Yes, start there. In the anthropics/claude-code-monitoring-guide repository, `claude_code_roi_full.md` is the complete implementation guide for the Claude Code ROI Measurement Guide, and the README's "Getting Started" part sends readers to it. According to the README, that file gives detailed setup instructions, real-world examples and actionable insights for your organization. The other listed files are narrower: Docker Compose and metrics collection setup, example automated reports, and a prompt template for generating productivity reports.